# Worked example: confining Claude Code's file edits to the working directories

A developer wants Claude's editing tools to stay inside the project, even in sessions that run in `bypassPermissions` mode. Her Claude Code version is v2.1.314 or later, so she adds this to `~/.claude/settings.json`:

```json
{
  "permissions": {
    "blockWritesOutsideWorkingDirectories": true
  }
}
```

Before the change the key was unset, which is the default, and writes outside the working directories followed her permission mode. (One exception to that default exists: the block is also on while Claude Code can't read the `permissions` object in managed settings.) With the key set, `Write`, `Edit`, and `NotebookEdit` refuse outside paths in every mode, apart from some of Claude Code's own files.

She then checks the result. Her home directory isn't a working directory, so she asks Claude to create `~/block-test.txt` with the Write tool. Claude Code refuses, and the refusal states that the setting blocks writes outside the working directories.

Next she notices that a repository she cloned sets the same key to `false` in `.claude/settings.json`. That has no effect on her block. The key is a Boolean allowed in any settings file, `false` equals unset, and one `true` in any file the session loads is enough. Lifting the block would mean deleting the key from every file that sets it and restarting Claude Code.

Two limits remain. Shell commands, MCP tools, and programs run by hooks aren't restricted by the key, so she turns on sandboxing to limit where shell commands write. In a cloud session Claude Code might not apply the key at all, because the file tools there run in a container that is itself the boundary.